**Which Google Cloud option keeps the direct API's request shape**

Someone who already sends `"model": "claude-opus-5-5"` in the JSON body and `anthropic-version: 2026-10-21` as a header to `api.anthropic.com` will find those two settings unchanged on one of the two Google Cloud options for the Messages API (beta Create a Message). The Google-managed option moves the model into the URL and the version into the body. The option whose example leaves both where the direct Claude API has them is Google Cloud (Anthropic managed), on the host `claude.googleapis.com`.